**Q: Urgent hotfix. Can I upload a patched plugin straight into our `public_git` marketplace in Claude Enterprise and update the repo afterwards?**

No. A marketplace whose source is `github`, `gitlab` or `public_git` is synchronized from a Git repository, and nothing can be uploaded to it. The Claude Enterprise Plugins API can't delete its plugins either. Both limits have the same cause: the next synchronization would undo the upload or the deletion.

Make the fix in the connected repository and let synchronization store it as a new version. The same applies if you decide to pull the plugin entirely: change the repository. Uploads are for marketplaces with the `manual` source, and through the API only organization-owned ones.